**Q: A friend's Claude export had the saved data from her artifacts in it, so I figured artifact contents are all included. Is that right?**

No. A Claude data export lists artifacts as links and leaves out their contents. That means no artifact text, files, saved data, comments, or earlier versions, and none of the files that were uploaded to artifacts.

Your friend's experience fits a change that is in progress. Anthropic is taking artifacts' saved data out of exports, and an export may still contain it until the change reaches that user. Don't plan around receiving it. If you want your own copy of an artifact, open it in Claude and export or download it, provided that option is available.